Priya builds internal tools at a mid-sized bank and has been wiring an assistant to trading systems over the Model Context Protocol (MCP). She keeps hitting questions that surely other banks have faced, and so far her only outlet has been cold-messaging former colleagues. She wonders whether a shared community exists and whether an outsider like her is allowed in.

The place for her is the MCP Financial Services Interest Group (FSIG), a community group that brings together people from regulated financial institutions to identify shared MCP adoption and interoperability problems and exchange implementation experience. Membership is open to anyone. To get in, Priya joins the `#financial-services-ig` channel on the MCP Contributors Discord. That channel is the entry point, and it is also where the group's Facilitators collect suggestions for upcoming meeting agendas.